`deniedMcpServers` and `disableClaudeAiConnectors` are MCP-related settings keys in Claude Code. `deniedMcpServers` blocks specific MCP servers, which you identify by URL, command, or name. `disableClaudeAiConnectors` turns off claude.ai connectors so that Claude Code doesn't fetch them. Both can go in any settings file: user (`~/.claude/settings.json`), project (`.claude/settings.json`), local (`.claude/settings.local.json`), or the managed settings your organization deploys.